**Uploading from asynchronous code**

A chat bot for a gaming community runs on an event loop and passes patch-note PDFs to Claude. Its author opens and reads each PDF by hand in a separate helper, unsure whether file reading is safe inside async code.

The Anthropic Python SDK covers this case for the Claude Platform Files API. With `AsyncAnthropic`, the SDK's asynchronous client, passing a `pathlib.Path` or any other `PathLike` as the `file` argument is async-safe, and the SDK reads the file itself. The helper can be removed:

```python
import anthropic
from pathlib import Path

client = anthropic.AsyncAnthropic()

async def store_patch_notes():
    uploaded = await client.files.upload(file=Path("patch_notes.pdf"))
    return uploaded.id
```

The returned ID is then used as `file_id` in content blocks of Messages API requests. No beta header is sent, which requires SDK 0.124.0 or later. Each file can be up to 500 MB.